A six-person analytics team wants to try Claude on their laptops next week, and Tomás, their administrator, needs the quickest route to a working pilot on Google Cloud. For Claude Desktop on 3P with Google Cloud's Agent Platform (formerly Vertex AI), the simplest start is a service-account key. Tomás places the key file on each device and points `inferenceVertexCredentialsFile` at it.

This approach suits a proof of concept or a single team. It is not recommended for broad rollout. The key is a long-lived secret distributed to every device, and all six analysts would share one service account, so Cloud Audit Logs carry no per-user identity. When the pilot grows into a company-wide deployment, Tomás can move to in-app Google sign-in or in-app Workforce Identity sign-in, which need nothing on each device and identify users individually.